# Design note: wrapping beta agents and environments from the Anthropic Python SDK

This note plans an internal wrapper over two beta resources of the Anthropic Python SDK: Managed Agents agents at `client.beta.agents` and environments at `client.beta.environments`. They look alike, so the differences determine the wrapper's interface. `**params` denotes keyword parameters.

**Agents.** Four methods return one `BetaManagedAgentsAgent`:

- `create(**params)`: POST /v1/agents
- `retrieve(agent_id, **params)`: GET /v1/agents/{agent_id}
- `update(agent_id, **params)`: POST /v1/agents/{agent_id}
- `archive(agent_id)`: POST /v1/agents/{agent_id}/archive

`list(**params)` calls GET /v1/agents and returns `SyncPageCursor[BetaManagedAgentsAgent]`.

**Environments.** Four methods return one `BetaEnvironment`:

- `create(**params)`: POST /v1/environments
- `retrieve(environment_id)`: GET /v1/environments/{environment_id}
- `update(environment_id, **params)`: POST /v1/environments/{environment_id}
- `archive(environment_id)`: POST /v1/environments/{environment_id}/archive

`list(**params)` calls GET /v1/environments and returns `SyncPageCursor[BetaEnvironment]`.

**Decision 1: deletion belongs to environments only.** `client.beta.environments.delete(environment_id)` sends DELETE /v1/environments/{environment_id} and returns `BetaEnvironmentDeleteResponse`. The agent methods include `archive` but no `delete`, so the shared base class omits deletion.

**Decision 2: `retrieve` is not shared.** The agent signature accepts `**params` after the ID, and the environment signature takes the ID alone.

**Decision 3: versions reuse the agent renderer.** `client.beta.agents.versions.list(agent_id, **params)` calls GET /v1/agents/{agent_id}/versions. It returns `SyncPageCursor[BetaManagedAgentsAgent]`, the same type as the agent list, so one display routine covers both.

```python
def agent_with_versions(client, agent_id):
    agent = client.beta.agents.retrieve(agent_id)
    versions = client.beta.agents.versions.list(agent_id)
    return agent, versions
```